**Q: I noticed a contact-research skill in the Common Room plugin. What is it for, and how do I set it off?**

It researches one specific person using Common Room data, including people who aren't yet in your workspace. The skill ships in the partner-built Common Room plugin in Anthropic's knowledge-work-plugins GitHub repository, a plugin that connects Claude to Common Room's MCP server for go-to-market workflows. Its description lists these triggers: "who is [name]", "look up [email]", "research [contact]", "is [name] a warm lead" and "what does [email] do". Any other contact-level question also counts, so you don't need to match those phrases word for word.